**Is `media_type` needed when Claude gets an image link?**

No. For a picture hosted on the web, a Claude API request leaves out `media_type` and skips base64 encoding entirely; the Python code only passes the address along. `media_type` and `data` belong to the base64 form. The link-based form is the URL image source, written `{"type": "url", "url": ...}` inside an image block.

```python
import anthropic

content = [
    {"type": "image", "source": {"type": "url", "url": "https://example.com/image.png"}},
    {"type": "text", "text": "Describe this image"},
]

response = anthropic.Anthropic().messages.create(
    model="claude-opus-5-6",
    max_tokens=16000,
    messages=[{"role": "user", "content": content}]
)
```